Some Claude Code restrictions have no field of their own in the Enterprise Admin Console. To stop reads of the current directory's `secrets` folder, block `claude-opus-4-6`, and disable workflows, an admin writes the settings the way `managed-settings.json` does:

```json
{
  "permissions": {
    "deny": ["Read(./secrets/**)"]
  },
  "deniedModels": ["claude-opus-4-6"],
  "disableWorkflows": true
}
```

The object goes into the editor on the **Claude Code** page, reached through **Organization settings > Products > Claude Code**, and **Save changes** stores it.